To try a workspace she just set up, the developer of a gardening advice app reaches for last spring's connectivity script, which still names the workspace that the app has always used. Running it unchanged would exercise the wrong workspace.

Enterprise Frontier Safeguards (EFS), in beta on Claude Models on Google Cloud (Anthropic managed), applies to every request to every model in a workspace where it's turned on. Checking the setup therefore begins with test requests that use the new workspace's ID. She edits the script to carry that ID and fills it with harmless prompts, because test requests must hold no sensitive data until her bucket selection takes effect.

The ID matters after testing as well. Each later request that EFS should cover, including the app's production calls once they move over, has to use the same workspace ID.